To remove a file from the Claude Files API, look up its metadata, download it, or see which files exist, Java code stays on the same accessor that it used for uploading. Removal is `client.files().delete(String fileId)`, metadata lookup is `client.files().retrieveMetadata(String fileId)`, downloading is `client.files().download(String fileId)`, and enumeration is `client.files().list()`. The Files API is out of beta in the Anthropic Java SDK, and using `client.files()` with no beta header requires version 2.56.0 or later.

```java
// fileId is a String that identifies a stored file
client.files().retrieveMetadata(fileId);
client.files().download(fileId);
```